# Security review notes: what each control leaves uncovered

These notes assess an agent on Claude Managed Agents (beta) that relays customer questions, uses both web tools and runs in multiagent sessions. Each entry names a control, its gap and the follow-up.

**The seen-URL rule.** `web_fetch` opens only URLs that have already appeared in the session through accepted sources, which lowers the chance that injected text builds a URL carrying private data. End-user text, search results, fetched pages and custom tool results can all still add URLs. Keep `allowed_domains` set. The Messages API's similar rule uses different sources, so assumptions from it do not carry over.

**The boundary between agents.** A URL from another agent is openable only if it reached that agent through an accepted source. The result of a direct custom tool call is one, even when Claude wrote the text because the tool repeats its input.

**The domain list on `web_fetch`.** It places no limit on `bash`. Limit the environment's network too.

**The domain list on `web_search`.** It decides which sites results come from and has no effect on the query's contents. If the agent handles data you would not want sent in a search query, use `always_ask`, which holds each call for approval. Otherwise use `always_allow`.

**The `auto` policy.** The server evaluates each call and allows, denies or pauses it, but it reads relayed end-user text as your instruction. The same goes for any `user.message` text and a `user.define_outcome` description. Because this agent relays such text, `bash` needs `always_ask`, as does any custom tool that customer text alone should not trigger. Wherever `auto` remains, pair it with limited networking, a narrowly permissioned key, a budget and an idle-session alert.